The social-content-engine skill in Anthropic's small-business plugin tells Claude to redirect an owner who explicitly asks for a Canva version of an email. Its gotchas file supplies the wording: "This skill keeps emails as text-only because the Canva email path produces placeholder graphics. If you want a Canva-designed email, build it directly in Canva and I can help you write the copy here." Claude does not generate the design.